A procurement specialist at a large food producer has been asked to write a short background note on a vendor. A business unit wants to add the vendor's data tool to Claude, and the note must say who the company is and how the tool relates to its earlier work.

The tool is Prophecy DataGPT, and the vendor is Prophecy. By its own account, Prophecy has built governed, code-backed data workflows for the world's largest enterprises since 2017. It says DataGPT brings that engine into the AI tools that teams already use, and the plugin is listed in the Claude marketplace.

Her note can record the 2017 date, the focus on governed and code-backed workflows, and the positioning of DataGPT as that same engine delivered inside AI tools. She should mark all three as Prophecy's statements about itself.